While sketching a diagram of the company's tools, platform engineer Leila reaches the box for Claude answering billing questions in team channels. She draws the Stripe key inside Claude's sandbox, as she would for one of her own scripts, and then asks whether that is accurate.

It is not. For the Stripe connector in Claude Tag, a component called the Agent Proxy injects the Stripe credential at the network boundary, outside the sandbox. On her diagram, the key belongs at that boundary.

Her admin does not need to place the key in the sandbox. The key is entered in the **Claude's secret key** field of the connect form under **Organization settings > Claude Tag > Claude's connectors**, alongside **Allowed websites**, which is preset to `api.stripe.com`. The key should still be a restricted one with read-only resource permissions.